**Making channel preferences carry over between sessions**

Suppose you want Claude's replies in a Slack channel to be short and its digests to arrive as tables, in new threads as well as the current one. With Claude Tag, saved instructions become the starting point for later sessions in the same channel. You save them by describing how the channel should behave and asking Claude to remember it, in a message that opens with `@Claude remember for this channel:` and continues with your preferences.